An operations lead at a grocery chain wants Anthropic to host her store assistant, but her company routes outside API calls through its own internal proxy. She asks whether that combination can work. In Anthropic's commerce-agents repository, the Managed Agents path runs on the Anthropic API by default and also works with an in-house gateway, provided the gateway acts as a pass-through proxy for the deploy script and the session endpoints. The endpoint is chosen by setting `ANTHROPIC_API_URL` for the deploy script. Had she asked about her cloud provider's model service instead, the answer would be no: Managed Agents runs on Anthropic-operated infrastructure, so it has no GCP Vertex AI, AWS Bedrock, or Microsoft Foundry variant.